Automatic retry of throttled `web_search` calls is part of Claude's Message Batches API. The batch worker throttles the web search server tool for each organization to protect that organization's web-search rate limit. When a request is held back by this throttle, the batch retries it on its own, and the developer doesn't need to handle it. Very large web-search batches might still take longer to complete.